Tired of late payments, a freelance photographer asks Claude to build her something new that follows up with clients who haven't paid. Anthropic's Small Business plugin already ships a skill called `invoice-chase` that is close to this request, and the build-agent skill's gotchas file warns against building a skill that already exists. A duplicate clutters the plugin's router, the part that picks the right skill from a plain-English request. It also competes for triggers with the shipped skill and will be maintained by nobody. Building "chase unpaid invoices" from scratch is the file's bad example. The good example has Claude offer to check the existing skill first:

```
This is close to what `invoice-chase` already does. Want me to check whether
it covers your case before we build something new?
```